**I keep mixing up `model_map` and `model_id_overrides` in self-hosted Claude Managed Agents. I was about to put a new model in `model_map` for our Microsoft Foundry install. Right place?**

Wrong one for Foundry. On a self-hosted Claude Managed Agents server, the setting that names a model newer than the server's release follows the `inference.provider` value:

| `inference.provider` | Where calls go | Add the newer model to |
| --- | --- | --- |
| `vertex` | Claude Models on Google Cloud (Google managed) | `model_id_overrides` |
| `foundry` | Microsoft Foundry | `model_id_overrides` |
| `gateway` | A model gateway that you run | `model_map` |

Your install therefore needs an entry in `model_id_overrides`. If your Foundry account uses the model's Claude API ID, map that ID to itself. Restart the servers once the change is saved.